**My assistant often needs three independent lookups, and my teammate's agent needs its calls kept one at a time. Is there one Claude feature we should both read up on?**

Yes, parallel tool use. That is the Claude Platform feature for parallel tool calls, and it is under the developer's control in three ways: you can enable parallel calls, format them and disable them. Your assistant with its independent lookups is a case for enabling them, and your teammate's agent is a case for disabling them. The guidance for parallel tool use also addresses message history and troubleshooting, which is relevant to you once parallel calls are turned on.